`{"type": "any"}` and `{"type": "tool", "name": "..."}` are the `tool_choice` values that force tool use, and Claude Fable 5.2 answers either one with a 400 `invalid_request_error`. To get schema-valid JSON through the Messages API, keep this setting:

```json
{"tool_choice": {"type": "auto"}}
```

Then set `strict: true`, which is strict tool use. JSON outputs are the other option. Both belong to structured outputs, which Claude Fable 5.2 doesn't offer in an organization with customer-managed encryption keys.